**The Claude Console shows who paid in Linked billing**

The Claude Console is the place to check the bill for requests sent under Linked billing, the beta feature that lets a Claude Platform OAuth app charge Claude API usage to a customer's Claude organization. The API response can't serve that purpose. A billed request that succeeds comes back as a normal response, and nothing in it says which organization paid.